A product designer starting her own company has a wish list of twenty features and no idea which belong in the first thing she shows people. The prototype exercise in Anthropic's Founder's Playbook narrows the list to one. She defines the single core interaction her solution depends on and directs Claude Code, the agentic coding environment, to build only that. When it is ready, she puts it in front of five people from her validated target profile, the group her research identified as having the problem, and asks them to try it out. According to the guide, what she learns in those five conversations determines whether she keeps building or goes back to the drawing board.